The `build-agent` skill's capture guide, part of Anthropic's Small Business plugin, singles out two of its five recommended questions as mattering most: "What went wrong the last time this went badly?" and "What would you never want this to do on its own?". The first reveals the failure mode and the second reveals the hard limit. According to the guide, those two things are what turn a fragile automation into one the owner will let run unattended.